The Scientific Problem Selection skill for Claude is a systematic workflow based on Fischbach et al., 2024. It guides scientists from initial ideation through project execution, and its aim is to help them choose high-impact problems. The skill therefore covers the span of a research project, from the first ideas to carrying out the work. Its package name is scientific-problem-selection.